# Standard and Priority Tier Side by Side on the Claude API

Service tiers are a legacy part of the Claude API, and there are three of them. Two differ mainly in how their requests are prioritized.

| | Standard | Priority Tier |
| --- | --- | --- |
| Who has it | It is the default tier for all API requests | Only organizations with an existing capacity commitment |
| Treatment | Prioritized alongside all other requests | Prioritized over all other requests |
| Availability | Best effort | Helps minimize "server overloaded" errors, even at peak times |
| Purpose | Piloting and scaling everyday use cases | Continued use by commitment holders through their contract end date |

Holding a commitment does not place every request in the right-hand column. Priority Tier capacity is expressed as input tokens per minute and output tokens per minute. Anthropic assigns a request to Priority Tier when the organization has enough capacity in those measures. When it does not, the request runs at standard tier instead.

An organization cannot move into the right-hand column by buying a new commitment, because Anthropic has stopped selling them. A team that needs guaranteed capacity should contact sales at https://claude.com/contact-sales.

The third tier, Batch, answers a different question: whether the work can wait. It is best for asynchronous workflows that tolerate delay, or that benefit from running outside the organization's normal capacity. A job that tags last month's product reviews fits Batch, while a chat assistant in its pilot phase fits Standard.